Updating devices to Claude Desktop 19.56994.0 or later can send plugin hooks to SSH hosts that received none before. In earlier versions, a device key such as `blockedMarketplaces`, `disableSideloadFlags`, or `pluginConfigs` blocks the copying of every plugin's hooks. Starting with that version, hooks that Claude Code runs on the device can be copied despite the key. To keep all plugin hooks off the hosts through the update, first set one of two Claude Code managed settings keys: `disableAllHooks` or `allowManagedHooksOnly`.